**`ccr_role_channel_assignment_updated` (Compliance API activity)**

`ccr_role_channel_assignment_updated` is emitted to the Compliance API feed (`GET /v1/compliance/activities`) when an org owner or admin sets or replaces the list of Slack channels for an RBAC (role-based access control) role. These are the channels that the role's holders may configure through the delegated Claude-in-Slack channel-manage surface. Two numeric fields describe the write: `channel_count` is the number of channels assigned after it, and `previous_channel_count` is the number assigned before it.